Daniel keeps the books for two cafés owned by different people, each with its own Pine Labs merchant account. After connecting Claude while signed in to the first café's account, he asks why the second café's sales do not appear.

The Pine Labs One connector for Claude returns results scoped to the signed-in merchant account. Access is secured through OAuth, a sign-in method in which the user authorizes the connection to their account. Whatever Daniel views through Pine Labs One, whether transactions, settlements or stores, belongs to the merchant account he authenticated with. The second café's figures sit under a different merchant account, so they are outside the results of his current sign-in.